**Switching on a file feature that is still in beta**

An engineer on a logistics dashboard has Java and Go services that store shipping manifests for Claude. She wants a file capability that is still in beta and has started writing raw HTTP calls just to opt in.

Anthropic's SDKs already handle this for the Files API. For a Files feature in beta, she calls the SDK's beta namespace and passes that feature's beta in the place her language provides:

| SDK | Beta namespace | Betas go in |
| --- | --- | --- |
| Python, TypeScript, Ruby | `client.beta.files` | `betas` |
| PHP | `$client->beta->files` | `betas` |
| C#, Go | `client.Beta.Files` | `Betas` |
| Java | `client.beta().files()` | `.addBeta()` |
| Rust | `client.beta().files()` | `.add_beta()` |

Her Java service uses `client.beta().files()` with `.addBeta()`, and her Go service uses `client.Beta.Files` with `Betas`.